A deal-affecting issue found early in a review of 300 contracts should not wait until the last contract has been read. To surface it sooner, large categories are processed batch by batch, the running list of issues is refreshed as each batch ends, and anything rated red is raised right away. This batch-processing instruction to Claude appears in `diligence-issue-extraction`, a skill in the corporate-legal plugin of Anthropic's claude-for-legal repository.